**One of my self-hosted Claude Managed Agents workers died mid-session and there are still files in `/mnt/memory/`. Will something come along and remove them?**

Removing them is up to you. In self-hosted Claude Managed Agents (beta), `/mnt/memory/` holds the worker's working copy of any memory store the session attached. The worker normally deletes that copy on finishing with the session, but if it exits without running its teardown, the copy stays on disk.

Three related jobs belong to you as the host: clearing out leftover copies, setting the permissions on that path, and keeping sessions isolated from each other when they share a filesystem.